An agent built on a Fable model may need to leave long tool calls running on all three AWS offerings. Two Fable versions are listed for async tools (the Messages API feature using `status: "running"` results and the wait tool) on Amazon Bedrock, Claude Platform on AWS, and Amazon Bedrock (bedrock-runtime) alike, the last through InvokeModel only, without Converse or AWS GovCloud. They are Claude Fable 5.1 and Claude Fable 5. The pair is supported on the remaining platforms as well, with Microsoft Foundry (hosted on Azure) as the single exception.